Model choice, chat length and file size are the factors that determine how soon someone using Anthropic's AI assistant runs into a cap. Anthropic states this on claude.com in its note that usage limits apply to Claude.